**Q: I maintain an MCP server and want agents to authenticate with WAG. Am I limited to agents from Claude Managed Agents?**

You have two routes. You can learn how to accept Workload Authorization Grants (WAGs) from Claude Managed Agents specifically, or you can use the protocol extension to add support for any agent platform. WAG is an open standard built on OAuth, so it isn't confined to Anthropic's products. If you later want to adopt WAG in an agent platform or some other tool, Anthropic's guidance from December 8, 2026 is to read the specification and follow its development on GitHub.